**Q: We already group Claude Code spend with `actor`, but I need it per API key now. Different API?**

Same API, different grouping. Keep calling the cost endpoint of the Usage and Cost Analytics API (in beta), keep `products[]=claude_code` so that results cover Claude Code, and replace `actor` with `api_key_id` as the grouping dimension. The query parameters change from the per-user form:

```text
products[]=claude_code&group_by[]=actor
```

to the per-key form:

```text
products[]=claude_code&group_by[]=api_key_id
```

Don't confuse this with `/v1/organizations/cost_report`, the cost endpoint of the legacy Usage and Cost API. That older endpoint groups costs by workspace or description, so the per-key Claude Code breakdown comes from the Analytics API.